For its snow-report writer, a ski resort wants a single fallback: whenever the Claude API replies with an error of any status, show yesterday's report. Listing statuses one at a time isn't needed, because each SDK can handle every error response at once:

| SDK | Every error response |
| --- | --- |
| Go | `errors.As(err, &apierr)`, with `apierr` a `*anthropic.Error` |
| Java | `AnthropicServiceException` |
| PHP | `APIStatusException` |
| Ruby | `APIStatusError` |
| Rust | `CallError::Api(error)` |

If the report is streamed, the API can also send an error event inside the stream. The Java, PHP, and Ruby classes above catch those events too. Go and Rust need a second check: `errors.As(stream.Err(), &apierr)` in Go, and a match on `StreamError::Event(error)` in Rust. Connection failures and client timeouts are not error responses, so they have other handlers.